**Q: Suppose a workload has to be HIPAA eligible. If I choose an advisor that isn't a Covered Model, say Claude Opus 5.5, and run with zero data retention, does the advisor tool then qualify?**

It still doesn't. The HIPAA status of the advisor tool, the beta feature that lets an executor model consult a stronger advisor model mid-generation, is "Not eligible". A workload that needs HIPAA eligibility cannot get it from this tool.

Choosing Claude Opus 5.5 solves a separate problem. Covered Models such as Claude Opus 5.6 require 30-day data retention unless your organization qualifies for zero data retention with them, and Claude Opus 5.5 is not a Covered Model. That choice affects the retention requirement only. Zero data retention eligibility and HIPAA eligibility are separate statuses, and the advisor tool has only the first.